# Briefing for anyone forking the assistant-ui × Claude Managed Agents quickstart

The quickstart at `managed-agents/assistant-ui` in anthropics/claude-quickstarts has several boundaries and known limits that a fork inherits.

**No authentication.** The demo has none, and `npm run dev` passes `--hostname localhost` so the dev server binds locally only. Tunneling it to the public internet first requires real authentication and per-user session scoping. The suggested approach is to put a user id in session `metadata` and check it in `ownedSession()`, the gate in `lib/owned-session.ts` that every session-touching route goes through.

**Session visibility.** That same function filters out sessions not tagged `metadata.quickstart="assistant-ui"`. Sessions made in the Console or by another quickstart therefore stay out of the sidebar, even if that leaves it empty. This is intended.

**File access.** Download chips rely on `files.list({ scope_id })`, which is newer than the rest of the API and may not be enabled for an organization. `lib/managed-agents/session-files.ts` catches a failure and still returns the mounted uploads, while downloads of files outside the session's set remain refused. Check this first when chips never appear for a file the agent wrote.

**Two edges left on purpose.** After review, both were kept because a fix costs more complexity than it is worth.
- When a chat's very first history fetch fails but the live tail (the open event stream) stays healthy, the transcript can sit empty behind an error banner. The next send or a tail hiccup retries the load, and sending always re-awaits the load first.
- Two custom-tool calls parked at once, whose result POSTs both fail, share one backoff timer and can retry a beat out of step. They converge because each success or failure re-sweeps the pending set. A hard stall requires one of them to silently exhaust all its attempts first.